**The workspace as the roll-up unit on Claude Platform on AWS**

The workspace is the unit by which Claude Platform on AWS groups activity and resources. Six things roll up to it: usage, quotas, cost, files, batches, and Skills. A workspace is also bound to a single AWS region, so a total for one workspace is a total within one region. The Claude Console, the web interface at `platform.claude.com`, therefore offers per-region breakdowns.